`harness-ui-design` is the stage 1 skill in Harness Loop by Thinh Le, a Claude marketplace plugin with a five-stage process for AI coding agents. The listing marks this stage as conditional. It is meant for use before a user-facing interface is built or changed, such as new screens, visual changes or a project's first design system, and it fixes items including tokens, type scale and layout.